# Lab Session: Asking Claude to Read a Chart Saved on Disk

**Goal.** A plotting script has written `sales_chart.png` to the working directory. In this lab you send that file to `claude-opus-5-6` with the Claude API Python SDK and print the reply.

**Part 1: prepare the bytes.** Three operations turn the file into something a request can carry. Mode `"rb"` reads raw bytes, `base64.standard_b64encode` encodes them, and `.decode("utf-8")` produces the string that the `data` field holds.

**Part 2: build the message.** Vision, meaning Claude's ability to take images as input, runs through the ordinary `client.messages.create` call. The user message's `content` is a list whose first entry is the image block. Your question is a second entry of its own, a text block that follows the image within the same message.

```python
import base64
import anthropic

client = anthropic.Anthropic()

with open("sales_chart.png", "rb") as f:
    image_data = base64.standard_b64encode(f.read()).decode("utf-8")

response = client.messages.create(
    model="claude-opus-5-6",
    max_tokens=16000,
    messages=[{
        "role": "user",
        "content": [
            {
                "type": "image",
                "source": {
                    "type": "base64",
                    "media_type": "image/png",
                    "data": image_data
                }
            },
            {"type": "text", "text": "Which month has the tallest bar?"}
        ]
    }]
)

for block in response.content:
    if block.type == "text":
        print(block.text)
```

**Part 3: confirm your understanding.** Point to the line that states the file format (`"media_type": "image/png"`). Count the blocks in `content`: there are two, image first and question second. Finally, note that the loop checks `block.type` before reading `.text`, since `response.content` can hold block types other than text.